Dana wrote a script that walks through her team's member list and logs each person out of Claude. It stopped with an error when it reached her own name. The script calls Sign Out User in the Claude platform's beta organization Users API:

```
POST /v1/organizations/users/{user_id}/sign_out
```

The error code was `cannot_sign_out_self`, returned with HTTP status 400. It means that the member named in the request is the same user the API key or token belongs to. Dana was using her own credential and had passed her own user ID as `{user_id}`. The error's `details` object has the type `BetaCannotSignOutSelfErrorDetails` and carries `error_code: "cannot_sign_out_self"`. To avoid the error, her script can skip the user who owns the key or token it runs with.